Can an application's prompts and responses be fetched through Anthropic's Compliance API when the application calls the Claude API with an API key? They cannot, and the same holds for Claude Console workloads, apart from a flagged message that the Safety Cases API returns. The chat, message, file, and session endpoints cover only Claude Enterprise content. What these workloads do expose is their administrative and resource events, which are read from the Activity Feed.